**The prompts "Search the web" and "Use web search" in Claude**

"Search the web" and "Use web search" are two phrases that a user of the Claude apps can put in a prompt to ensure that Claude uses web search, its tool for grounding answers in live web content. An example is "Search the web for upcoming meteor showers." The feature works with supported models, among them Opus 5.5, Opus 4.8 and Haiku 4.5. In a Team or Enterprise organization, web search has to be enabled workspace-wide by an Owner or Primary Owner before members can use it.